**Every turn, my code hunts for the final content block so it can attach a prompt cache marker. Is that bookkeeping really necessary?**

Not for that case. The beta Messages API (`POST /v1/messages`) has a top-level `cache_control` body parameter, which sits beside `model`, `messages` and `max_tokens` rather than inside a block. Setting it automatically applies a cache_control marker to the last cacheable block in the request, so your code no longer has to find that block itself.

The parameter is optional and may be `null`. It takes a `BetaCacheControlEphemeral` object, the same type used by the `cache_control` fields on individual blocks and tool definitions. Note the target: the marker goes on the last block that is cacheable.